The name and description of a skill that a connector provides can end up outside a Claude Enterprise organization's own key. The same holds for the rest of the skill's frontmatter and for its file paths, file sizes, and file hashes. Those details make up a per-connector skill list that Anthropic caches under its own key, and caching happens if an owner enables skills from connectors. The general rule for customer-managed encryption keys (CMEK) is that skills and plugins in chat content use the organization's key.